Halfway through a Claude Desktop coding session on a remote server, a bioinformatics student realizes that he started in the wrong project directory. His habit has been to abandon the session and open a new one in the right place.

Claude Desktop v19.39161.1 (2026-12-17) made that unnecessary for SSH sessions and for WSL (Windows Subsystem for Linux) sessions in the Code tab. A session that has no worktree could now move to another folder, with Change folder… or the `/cd` command. His SSH session has no worktree, so he types `/cd` and continues.

The same release let people in SSH and WSL sessions answer questions that MCP servers ask them. MCP servers are tool connections built on the MCP open standard. WSL sessions also got Add folder and `/add-dir`, which the release did not list for SSH sessions.